A person building a skill on Claude.ai won't have Claude run the automated loop that refines the skill's description so that it triggers more accurately. That loop depends on the `claude` command-line tool, invoked as `claude -p`, and so Claude is instructed to leave it out in that environment. The omitted step is called description optimization, and the instruction to skip it belongs to the skill-creator skill in the anthropics/claude-plugins-official repository.